**Review notes on a draft BigQuery Agent Skill**

*Under review: a long `SKILL.md` for an Agent Skill that guides Claude through BigQuery sales analysis. It has no evaluations yet.*

**Ordering.** Evaluations should exist before documentation of this length. Without them, we cannot tell which parts solve real problems and which anticipate needs that may never materialize. Please add them. A JSON shape with four fields works, where `expected_behavior` is a simple rubric. This PDF example shows the structure to adapt:

```json
{
  "skills": ["pdf-processing"],
  "query": "Extract all text from this PDF file and save it to output.txt",
  "files": ["test-files/document.pdf"],
  "expected_behavior": [
    "Successfully reads the PDF file using an appropriate PDF processing library or command-line tool",
    "Extracts text content from all pages in the document without missing any pages",
    "Saves the extracted text to a file named output.txt in a clear, readable format"
  ]
}
```

**Content.** Work through an analysis with Claude using ordinary prompts and no Skill, and note what you repeatedly have to tell it. That context is the reusable material: table names, field definitions, common query patterns and filtering rules like "always exclude test accounts".

**Conciseness.** The paragraph defining win rate is unnecessary. Ask the Claude instance helping you author the Skill to delete it.

**Structure.** We might add tables later, so have Claude move the table schema into its own reference file.

**Rule prominence.** A rule can be missed even though the Skill mentions it. If testing shows the test-account filter being skipped, options include placing it more prominently, changing "always filter" to "MUST filter", or restructuring the workflow section.